"What did the last run cost?" is a question that administrators of self-hosted Claude Managed Agents can answer inside the product. Risk detection reviews sessions in checks, and each review calls Claude Haiku 5.5 through the server's inference provider, which bills for those calls. The cost shown to administrators belongs to the last check that reached completion, and they read it on the **Risk detection** page.